**Four Claude Products, Four Jobs: A Comparison from Mid-Ohio Food Collective**

The software and data team at Mid-Ohio Food Collective, among the largest in the charitable food system, develops the FreshTrak platform for pantries and food banks. Anthropic's case study names four products the team builds with, and each has a distinct role.

| Product | What the Food Collective uses it for |
|---|---|
| Claude Tag | Engineers brief it in Slack. It works through the FreshTrak codebase, opens a pull request and takes the team through review rounds ahead of the CI/CD pipeline. |
| Claude Code | Engineers use it for larger refactors, migrations and multi-service changes, including the refactoring of legacy code that dates back more than 15 years. |
| Claude Design | It merges Figma designs from UI partners with requirements from customer interviews, producing one design system for all FreshTrak applications. |
| Claude Developer Platform | It underpins a recurring research environment that keeps leadership current on agricultural, economic, regulatory and environmental trends. |

One merge rule covers all code changes. A human engineer must approve, automated tests must pass, and the pull request must receive at least one round of Claude-assisted code review.

Mark Mollenkopf, Director of Software Engineering, commented on two of the products. He described the Claude Code refactoring as bringing new levels of access, security and an enhanced user interface to the old code. Of the design work he said, "Converting Figma to a design system has enabled us to accelerate what we're doing on our new application."

People outside engineering also appear in the results. A technical support team member, working through Slack, saw her first pull request reach production in under 12 hours. A business analyst started a Claude voice mode conversation while driving home from a food bank visit and had a working prototype after one weekend.